# Troubleshooting: scheduled and remote work in Claude Code

These entries cover cases where a different Claude Code feature fits the job, or where a requirement isn't met.

**A recurring job has to run while my computer is off.**
Desktop scheduled tasks run on your own machine. Create a cloud scheduled task instead, since it runs in the cloud and keeps going when the computer is off. Run `/schedule` in the CLI, or create the task from the web or the Desktop app.

**My scheduled task needs my local files and tools.**
Direct access to local files and tools is what Desktop scheduled tasks provide. Set the job up as a Desktop scheduled task.

**A teammate told me to set up a routine.**
Routines is the former name of cloud scheduled tasks. Besides a schedule, an API call or a GitHub event can trigger them.

**I just want to check something repeatedly in my terminal session.**
The `/loop` command repeats a prompt within a CLI session and is meant for quick polling.

**I can't pull a web task into my terminal.**
Teleport is the feature that brings a long-running task from Claude Code on the web or the Claude mobile app into the terminal:

```bash
claude --teleport
```

It requires a claude.ai subscription. The terminal CLI also supports an Anthropic Console account and third-party providers, so confirm that you have the subscription.

**I'm leaving my desk and want to keep working.**
Teleport moves work toward the terminal, which is the opposite direction. Remote Control is the feature that lets you continue from your phone or any browser.